Priya wrote a prompt template in `.claude/commands/slash-command-test.md` and now wants to trigger it from a Python notebook. She searches for a special method that runs commands.

With the Claude Agent SDK, a custom slash command (a shorthand that expands into a stored prompt) is sent as the query itself. She points `cwd` at the project folder and loads the project settings:

```python
from claude_agent_sdk import ClaudeAgentOptions, ClaudeSDKClient

async with ClaudeSDKClient(
    options=ClaudeAgentOptions(
        model="claude-opus-5-5",
        cwd="chief_of_staff_agent",
        setting_sources=["project"],
    )
) as agent:
    await agent.query("/slash-command-test this is a test")
    async for msg in agent.receive_response():
        print(msg)
```

The shorthand expands into the prompt stored in the file, with `this is a test` as its arguments. One condition applies: whenever `setting_sources` is set, it must include `"project"`, or the commands in `.claude/commands/` do not load.